The Admin API is only partly available on Claude Platform on AWS. Organization membership is managed with AWS IAM in place of the Admin API. Workspace member management, which means adding users to or removing them from individual workspaces, is not currently available either. Access to a workspace is governed by AWS IAM policies written against the workspace's ARN.